**`Can’t reach <host>, and automatic retries have stopped.` in Claude Desktop**

`Can’t reach <host>, and automatic retries have stopped.` is a message that Claude Desktop can show for an SSH session after sleep or a network loss, with the remote machine's name in place of `<host>`. Select **Retry** to reconnect. If **Retry** fails, check whether `ssh` to the same host also fails in a terminal on your computer. On Windows, use PowerShell for that check, because Desktop doesn't use the `ssh` in Git Bash or WSL.